**Which calls can't be made async**

Sharing a request with async tools doesn't let every kind of call keep running and take results later. In the Claude Messages API, three features are allowed next to async tools, subject to limits, while their own calls are excluded from async behavior. When planning which work to run asynchronously, leave out calls from server tools, the MCP connector and programmatic tool calling.